# Troubleshooting: a Claude Cowork scheduled task waited, or finished without a connector tool

**Symptom.** A scheduled task in Claude Cowork is sitting idle waiting for you, or it completed but never used a connector tool it needed, such as the one that sends email.

**What you can rule out.** For a task that works through connectors, a sleeping laptop isn't the explanation. Scheduled tasks, which Claude runs automatically or on demand, execute in the cloud. They need neither an awake computer nor an open desktop app.

**Likely cause.** The tool's permission is "Always ask." Under that setting, Claude is built to request approval before every use of the tool, in chat and in Cowork, whichever approval mode is active. A scheduled run may therefore wait for your answer, or it may finish without the tool. "Always ask" is in gradual rollout on Pro, Max, Ultra, Team, and Enterprise plans, and Team or Enterprise members may not have it because organization settings come first. Support in Dispatch and research is not yet complete.

**Fix for one task.**

1. On the web or in Claude Desktop, click "Scheduled" in the left sidebar. This is also where you view, create, and manage scheduled tasks.
2. Open the task and edit it.
3. Set its approval mode to Manual, the mode in which Claude pauses and asks for approval.
4. When Claude asks about the tool, choose "Allow for all scheduled runs."

That task can now use the tool without asking.

**If the task doesn't exist yet.** Type `/schedule` in any Cowork task to schedule it, or create it from the "Scheduled" list, then follow the steps above.